**Decoded my Entra token. What do I copy into `match`?**

*AKS pod, Entra Workload Identity, v2.0 token. I see `aud`, `oid`, `tid`, `azp` and more.*

Three of them go into the Anthropic federation rule, which decides whether the token can be exchanged for Claude API access:

```json
"match": {
  "audience": "<APP_ID>",
  "claims": {
    "oid": "9f8e7d6c-1a2b-3c4d-5e6f-...",
    "tid": "<TENANT_ID>"
  }
}
```

For `match.audience`, copy the decoded `aud` exactly. On v2.0 tokens it is a GUID: the client ID of the app registration that represents the Claude API audience. `match.claims.oid` takes the managed identity's object ID, and `match.claims.tid` takes your Microsoft Entra tenant ID.